**I'm a little nervous about connecting my Outlook.com account. Will Claude delete or send things without telling me?**

In chat, Claude asks first, as long as you're outside "Automatically approve" and "Skip all approvals" modes. With a personal Microsoft account connected through the Microsoft 365 connector (Free, Pro, Max, and Ultra plans), it checks with you before it sends, creates, changes, moves, or deletes anything. Searching and reading run without a prompt. You can change each tool individually under Tool permissions. Take care with "Automatically approve" mode, where these actions can run without asking unless an automated check flags them as risky or your organization requires approval, and that check can miss risky actions.